**`created_at` ties in a local transcript**

`created_at` often repeats across consecutive messages in a Compliance API local session transcript (Claude Enterprise), because all messages reconstructed from a single inference call inherit that call's timestamp. A system prompt marker, a user prompt and an assistant reply can each read `2026-07-09T14:02:11Z`. Sorting on the field can therefore lose the sequence, so preserve the order in which the endpoint returned the messages. The message `id` does not change for as long as the turn is retained.